**Fetched content arrives as a PDF or as plain text**

Code that processes web fetch results from the Claude Messages API has two formats to handle. PDFs come as base64, marked `"type": "base64"` and `"media_type": "application/pdf"`. Text comes marked `"type": "text"` and `"media_type": "text/plain"`. In both cases the contents sit in `data`. This object is the `source` field, which stands beside a nullable `title` and a nullable `citations` setting where `enabled` is false by default. All three belong to the `document` block found in the `content` of a `web_fetch_result`.

```json
{"type": "base64", "media_type": "application/pdf", "data": "..."}
```